# What to put in the tools list

A food-truck finder's developer has finished a TypeScript class that operates a browser and starts drafting a tool definition by hand for each action. She also wants page loads to begin sooner.

The SDK tool runner, which runs the agentic loop, accepts the driver instance itself. With the browser toolset class (beta, Python and TypeScript SDKs), your subclass of `BetaAbstractBrowserToolset20260801` goes straight into `tools`. Early start, which lets a call begin before the response ends, comes from streaming plus one flag:

```typescript
const browser = new MyBrowser(backend, { urlPolicy });
const runner = client.beta.messages.toolRunner({
  model: "claude-opus-5-6",
  max_tokens: 1024,
  tools: [browser],
  messages: [{ role: "user", content: "Open example.com and tell me the page heading." }],
  stream: true,
  runToolsEagerly: true
});
```

`MyBrowser` is the driver, `backend` your automation wrapper, and `urlPolicy` your `navigate` check. Python uses `client.beta.messages.tool_runner` with `tools=[browser]`, `stream=True`, and `run_tools_eagerly=True`.